**What's the actual loop for improving an Agent Skill's description? I plan to hand all my eval results to an LLM and let it rewrite.**

Give it only the train set failures. With your queries split into a train set (guides changes) and a validation set (checks generalization), the loop is:

1. Evaluate the current description on both sets.
2. Identify failures in the train set: should-trigger queries that did not trigger, and should-not-trigger queries that did.
3. Revise the description.
4. Repeat until every train set query passes or you stop seeing meaningful improvement.

Validation results must stay out of the revision process, and that rule applies equally when you edit by hand and when you prompt an LLM. Their role is to tell you whether the changes are generalizing.